**What string goes in `mcp_server_name` for GitHub on Claude Managed Agents? The URL?**

Not the URL. It takes the `name` you gave the server in `mcp_servers`. The GitHub MCP server is declared there with `type: 'url'`, the name `github` and the URL `https://api.githubcopilot.com/mcp/`. The agent's `tools` array then holds an `mcp_toolset` entry whose `mcp_server_name` repeats that name. In the TypeScript SDK:

```ts
const agent = await client.beta.agents.create({
  name: 'GitHub Agent',
  model: 'claude-opus-5-6',
  mcp_servers: [
    { type: 'url', name: 'github', url: 'https://api.githubcopilot.com/mcp/' },
  ],
  tools: [
    { type: 'mcp_toolset', mcp_server_name: 'github' },
  ],
});
```

No credential appears in this call. The GitHub MCP OAuth credential lives in a vault that you attach with `vault_ids` when creating the session.